**Briefing for an engineering manager: can we self-host one sandbox per agent session?**

Yes, with the conditions below. The product is Claude Managed Agents.

**Maturity.** It is a beta on the Claude API and on Claude Platform on AWS. The beta header is `managed-agents-2026-04-01`.

**Models.** Supported models include `claude-fable-5-2`, `claude-mythos-5-2`, `claude-opus-5-6`, `claude-sonnet-5-6` and `claude-haiku-5-5`. Older ones such as `claude-opus-4-5-20251101`, `claude-sonnet-4-6` and `claude-haiku-4-5-20251001` are supported too.

**Data.** A session is a stateful resource, and deleting its transcript is up to us; until then it remains. Zero Data Retention (ZDR) doesn't cover Managed Agents, apart from self-hosted Managed Agents under Legacy ZDR.

**Who does what in each setup.**

| Setup | Claims work | Starts the sandbox |
|---|---|---|
| `cma-sandboxes` Helm chart | Anthropic's dispatcher | The dispatcher, as a pod on our Kubernetes cluster |
| Spawn script | The `ant` CLI | Our script, on any platform |
| SDK poller | Our code | Our code |

The chart's pods don't support custom tools.

**Recurring work if we pick the chart on Google Kubernetes Engine (GKE).** The cluster must be on GKE 1.35, or on 1.36 at 1.36.3-gke.1767000 or later. Automatic minor version upgrades must be blocked by a maintenance exclusion, as they can cause sandboxes to fail. That exclusion expires no later than the end of support for the minor version, so someone has to own a manual upgrade before then, using the "Upgrading a GKE cluster" steps in the chart's install guide.